A platform engineer has limited the models her developers can chat with in Claude Code. She then remembers that sessions hand work to helpers, and considers auditing every repository by hand for helper definitions that name other models.

The `availableModels` allowlist in managed or policy settings already reaches past the main session. For subagents and teammates, it applies to the `model` field in subagent frontmatter, the Agent tool's `model` parameter, agent team teammate models, `CLAUDE_CODE_SUBAGENT_MODEL` and, on v2.1.197 and earlier, the model picker in the `/agents` wizard. It applies to the advisor model, whether that comes from the `advisorModel` setting or the `--advisor` flag. It also applies to the background agent model selected in the dispatch picker. A subagent or teammate with a blocked override runs on a fallback model instead of failing.